**Fields of an MCP sampling result**

`role`, `content`, `model` and `stopReason` make up a Model Context Protocol (MCP) sampling result, the completion that a client obtains from its LLM for a server. `role` is the message role. `content` is either a single content block, such as one text response, or an array of one or more blocks, such as multiple tool uses or mixed content. `model` names the model that generated the message. `stopReason` says why sampling stopped, if known. Sampling is deprecated as of protocol version `2026-07-28`.